Halfway through a session, a language-tutoring app checks a learner's quiz score with a tool. If the score is low, the developer wants Claude to switch to simpler vocabulary. His workaround is to tuck "use beginner-level words from now on" into the score that the tool returns, and Claude responds by asking the learner to confirm it.

On supported Claude models, the Claude API offers a mid-conversation system message, a system message sent partway through a conversation. It can deliver developer instructions that would otherwise end up in a `tool_result`, the block that returns a tool's output. Claude is trained to treat instructions in that block as potentially untrusted third-party content, which is the likely reason for the confirmation request.

The app returns just the score in the `tool_result` and sends the vocabulary rule as a mid-conversation system message. The alternative is a `user` turn after the `tool_result` block.